**A thin backend with no room for second attempts**

A screenwriting tool runs on a tiny serverless function that makes one Claude API call and returns the result. Now and then a model's safety classifiers, which some models have, decline a request. The developer wants another model to try without the function making a second call.

Server-side fallback does this inside the API. When a request is refused, the Claude API retries it on a fallback model within the same call and returns one response.

A related billing feature matters for long script sessions that use prompt caching, where a prompt prefix is written to a cache for reuse. Fallback credit bills the retry of a refused request on another model as if the conversation had been on that model from the start. As a result, the prompt-cache write is not paid twice.